**Seeing message text in a Claude Code heap snapshot**

Starting with Claude Code v2.1.359, the JavaScript heap snapshot that `/heapdump` writes leaves message text out. When you need to view the text that occupies memory, two conditions apply: Remote Control must be off, and you must be in a terminal session. A snapshot taken this way holds the entire conversation and your credentials, and it must stay private. The command to run is `/heapdump --with-text`.